Samir, a cloud engineer at an insurance software vendor, remembers a frustrating afternoon. The step that supplies his AWS credentials got stuck, and it sat there with no end until he noticed and stepped in. He asks whether that wait can still go on indefinitely.

Claude Code 2.1.332 put a limit on it. The release changed `awsCredentialExport`, Claude Code's AWS credential export, to time out after 10 minutes instead of waiting forever.

For Samir this has two consequences. A stuck export no longer waits without end on 2.1.332, because the timeout arrives at 10 minutes. An export that is slow but working has to finish inside those 10 minutes, or it times out as well. He checks which Claude Code version his machines run and makes sure his credential step completes within the limit.